A regional manager at a retail chain interrupts two colleagues every week. He asks HR what the leave policy says, and he asks an analyst to pull store sales into a chart.

Both requests can go to Claude Tag, which puts Claude in Slack on Team and Enterprise plans, though each needs its own connection, an external service an admin has connected for the channel.

For policy and runbook questions, Claude replies with the answer and the source it came from. That requires a docs connection like Google Drive, Notion, or Confluence.

For numbers, he writes the question in plain language, and Claude turns it into a warehouse query and a chart. That requires a data warehouse connection.

To see which of the two his channel has, he can post `@Claude what can you access from this channel?`